**What an API tracing span shows about a refusal**

API tracing on Claude Platform gives a request a span, the trace record for that request. For a declined request, the span holds two useful details: the refusal category and the model that served the request. Reading them helps a developer debug why the Claude API returned `stop_reason: "refusal"`. If rewording the request doesn't stop the refusals, the next step is to [contact support](https://support.claude.com/en/articles/9015913-how-to-get-support) and include the request ID.